**When the host is a running container**

Mei's team connects Claude Desktop SSH remote sessions to a development container. To repair the host's settings folder, `/etc/claude-desktop-ssh`, she starts the commands that build `/etc/claude-desktop-ssh.new`. The first line checks which file system `/etc` is on:

```bash
case $(stat -f -c %t /etc) in ef53 | 58465342 | 9123683e | 2fc12fc1) ;; *) echo "these lines are not for this kind of /etc"; false ;; esac
```

It prints `these lines are not for this kind of /etc`, and she considers deleting the check and continuing by hand.

The message means stop. The repair depends on `mv` renaming the folder, but on an overlay or a share, as in most running containers, `mv` can copy and delete the folder instead. Mei should rebuild the image, or remake that layer, so that root makes the folder and its files as at the first setup.